Retrieving brand visibility data from Claude involves several named tools. Citation rate has two, `get_citation_rate_cumulative` and `get_citation_rate_time_series`. Attributes are covered by `get_attributes`, `get_attribute_metrics` and `get_attribute_time_series`, and competitors by `get_competitors` and `get_competitor_attribute_metrics`. Two more are `get_brand_facts` and `get_ai_search_value`. Each of these nine retrieval tools appears in the Claude marketplace listing for the AthenaHQ plugin.